**How a region without a bucket is reported**

Customer-owned storage for Claude on Google Cloud's Agent Platform is set separately for every region, so a project can have the control enabled while some regions have no Cloud Storage bucket set. When you read the project's data controls through the Claude API (a beta endpoint that needs the `google-managed-data-controls-2026-09-01` header value), a status entry for such a region in `storage.status` carries the type `not_configured`.